The `system` parameter of a Claude request needs a particular structure for prompt caching: it must be a list containing a text block, and that block includes the `cache_control` field. The Claude Academy course "Claude with Google Cloud's Vertex AI" shows it in Python, with `system` holding the prompt text and `params` holding the request parameters:

```python
if system:
    params["system"] = [
        {
            "type": "text",
            "text": system,
            "cache_control": {"type": "ephemeral"}
        }
    ]
```